**Decision guide: matching an ad account's pattern to its cause**

The ad-manager skill in Anthropic's Small Business plugin has a diagnostics reference that names six signals carrying real meaning. Two terms recur: CTR (click-through rate) shows whether the creative earns attention, and frequency is how many times the average person saw the ad.

**If spend and cost per result are both rising,** the audience is running out. More budget will buy worse results rather than more of the same, and the reference calls this the most common misread in the whole discipline.

**If results hold steady while cost per result rises slowly,** the usual cause is auction pressure, meaning competitors are bidding more. The campaign is probably not broken. The channel is getting more expensive, which calls for a pricing conversation rather than an optimization one.

**If frequency climbs while CTR falls,** the cause is creative fatigue. The same people keep seeing the same ad and have stopped noticing it, so the fix is new creative, not more money.

**If CTR is strong but conversion is weak,** the ad is doing its job and the landing page or the offer is not. Do not touch the ad.

**If the top campaign supplies more than 70% of results,** the account is fragile, since one policy flag or audience burnout takes the whole thing down.

**If everything looks fine but the phone is quiet,** trust the phone. Check whether the lead form is broken, whether leads are going to a mailbox nobody reads, and whether the tracking is double-counting.